**Shell script, `ant`, two credentials in the environment. Which one is used?**

*New to this. My profile exports `ANTHROPIC_API_KEY`, and a support script runs `ant` commands for one linked customer with their token.*

The key is used. To run the `ant` CLI as a Linked billing customer, you set `ANTHROPIC_AUTH_TOKEN` to that customer's OAuth access token, a credential that can bill only them. When `ANTHROPIC_API_KEY` is present too, the CLI sends the key in place of the token. The Claude API then authenticates the request with your key, so the call isn't confined to that customer.

Remove the key from the script's environment before the command runs:

```bash
unset ANTHROPIC_API_KEY
```

Linked billing belongs to the Claude Platform OAuth beta, so behavior can change.